**Self-hosted sandbox setup order**

Setup of a Claude Managed Agents self-hosted sandbox on the Claude API with the `ant` worker assumes you already have an agent ID. The feature is in beta under the header `managed-agents-2026-04-01`.

1. Create a self-hosted environment.
2. Generate its environment key, the worker's credential, in the Claude Console.
3. On the worker host, export `ANTHROPIC_ENVIRONMENT_KEY` and `ANTHROPIC_ENVIRONMENT_ID`, then install the `ant` CLI.
4. Start `ant beta:worker poll`.
5. From your own machine, read the queue stats and confirm that `workers_polling` is at least 1.